An experienced inspector's impression counts as genuine evidence, so a remark that a surface looks wrong, that something sounded rough or that the colour is off is kept rather than dismissed, and such remarks are frequently right. The finding goes into the nonconformance report exactly as observed, marked `is_subjective: true`, with a plain statement that no measurable requirement was cited. That handling is what the ncr-writeup skill of Anthropic's Claude for Manufacturing plugin asks of Claude.